To finish one request, Rafael's server needs both a username typed by a person and a short answer from a language model. He assumed that these had to be asked separately.

In the Model Context Protocol (MCP) 2026-07-28 schema, one `InputRequests` map (server-initiated requests the client must fulfill) can combine an elicitation request and a sampling request. The `elicitation/create` entry asks for a GitHub username through a form, and the `sampling/createMessage` entry asks for a model-generated message capped at 100 tokens:

```json
{
  "github_login": {
    "method": "elicitation/create",
    "params": {
      "mode": "form",
      "message": "Please provide your GitHub username",
      "requestedSchema": {
        "type": "object",
        "properties": { "name": { "type": "string" } },
        "required": ["name"]
      }
    }
  },
  "capital_of_france": {
    "method": "sampling/createMessage",
    "params": {
      "messages": [
        { "role": "user", "content": { "type": "text", "text": "What is the capital of France?" } }
      ],
      "maxTokens": 100
    }
  }
}
```

Rafael returns such a map as `inputRequests` in an `InputRequiredResult`.